Ibrahim maintains a repository shared by five developers. He has been messaging each newcomer a reminder to turn on security self-review in Claude Code, and people keep missing it. He would rather have the repository carry the setting.

He can declare the security-guidance plugin in the project's checked-in settings file, `.claude/settings.json`:

```json
{
  "enabledPlugins": {
    "security-guidance@claude-plugins-official": true
  }
}
```

This turns the plugin on in the local Claude Code sessions his teammates start in that repository. The file alone doesn't finish the job, because each teammate also runs the following command once per clone:

```text
claude plugin install security-guidance@claude-plugins-official --scope project
```

Someone who clones the repository a second time runs the command again for that clone. Ibrahim adds it to the onboarding checklist.